`@modelcontextprotocol/ext-apps@1.2.2` is a CDN pin in the mcp-server-dev plugin from Anthropic's claude-plugins-official GitHub repository. It fixes the `@modelcontextprotocol/ext-apps` package at version 1.2.2 and is stated in two files of the `build-mcp-app` skill: `build-mcp-app/SKILL.md` and `build-mcp-app/references/widget-templates.md`. That skill adds interactive UI widgets, such as forms, pickers and confirm dialogs, rendered inline in chat. The pin was last verified in 2026-03.